**Why an externally hosted plugin doesn't install automatically**

In Claude Desktop on 3P, a marketplace plugin that lives in another git repository may not install automatically, though users can still install it by hand. Installing at the newest commit with no SHA given happens only when the organization's git marketplace has a credential and isn't pinned. Every other marketplace, including Anthropic's, needs the exact commit stated for automatic installation, which is done by putting a full commit SHA in the plugin source's `sha` field.